Mid-conversation system messages had their availability restated in the Claude Platform release notes on July 15, 2026, as a correction to earlier notes. The models named were Claude Fable 5, Claude Mythos 5, and Claude Opus 4.8. The platforms named were the Claude API, Claude in Amazon Bedrock, and Claude Models on Google Cloud (Google managed). Using the feature required no beta header.